An engineering manager likes her incident agent's answers but wants a short summary line for executives. She wonders whether changing its behaviour means replacing the agent and updating references to it.

An optional step in Part 1 of Anthropic's Ship Your First Managed Agent workshop, built on Claude Managed Agents, covers this case. She gives Claude Code this prompt about the commander, the workshop's incident commander agent:

```
make the commander end every answer with a one-line status for an exec
```

The agent ID stays the same after the change. What she has done is publish version 2 of the same agent. To see the new behaviour, she starts a new session in the dashboard and asks her question again.